Before any returns are tabulated, a client performance report needs its scope settled: which client and household it is for, whether it covers all accounts or a specific one, and whether the period is a quarter, year to date, annual or a custom range. It also needs a benchmark, which can be the S&P 500, a 60/40 blend or a custom one matching the investment policy statement (IPS), and the firm's logo, colors and disclaimers. Those parameters make up the first step of client-report, a skill in Anthropic's anthropics/financial-services repository.